**How to write regression tests for preserved thinking in a model router**

A router that sends one conversation to several Claude models needs tests for the Claude API's *prefix check*, which compares the history before each replayed `thinking` block with what the block's `signature` recorded. Four tests cover common gaps.

1. **Clean upgrade.** Produce a block with Claude Sonnet 5.5 or Claude Haiku 5.5 and replay the unchanged history to Claude Opus 5.5. On 2026-10-14 this was observed to return `[]`, meaning no findings.
2. **Edited upgrade.** Repeat the test after altering the first user message. The observation from the same date recorded a `prefix_binding_mismatch` drop.
3. **Edit plus downgrade, then return.** Start on Claude Fable 5.1, edit earlier content while routing a turn to an older model that cannot read those blocks, then send another Claude Fable 5.1 turn. Place the assertion on that return turn, since the edit is still in the history and shows up there as an ordinary prefix break. Expect a 400 when `prefix_mismatch_behavior` is `"error"`, and a `prefix_binding_mismatch` drop when it is `"drop_block"`.
4. **One reworded tool.** Change the description of a single tool between turns. The comparison covers each tool's name, description and `input_schema`, so all thinking produced before the change becomes invalid.

Have the test runner record results for all turns of each conversation. Test 3 shows why: a runner that inspects only the request where the `model` field changed sees no prefix break there and reports a false pass. Apply the same per-turn scan and measurement when examining real mixed-model traffic.